**`visualize_citations`: footnotes from Claude API citations**

`visualize_citations` is a Python helper function defined in the Claude Cookbook that renders the structured citations of a Claude API response as footnotes. It appends a numbered marker such as [1] after each cited text block, then lists every unique `cited_text` with its `document_title` below the answer. The same helper formats both plain text and PDF responses. A condensed version of its logic for an `anthropic` SDK response:

```python
def visualize_citations(response):
    citations_dict, citations_list, formatted_text = {}, [], ""
    for content in response.content:
        if content.type == "text":
            text = content.text
            if hasattr(content, "citations") and content.citations:
                for citation in content.citations:
                    cited_text = " ".join(citation.cited_text.split())
                    key = f"{citation.document_title}:{cited_text}"
                    if key not in citations_dict:
                        citations_dict[key] = len(citations_dict) + 1
                        citations_list.append(
                            f'[{citations_dict[key]}] "{cited_text}" found in "{citation.document_title}"'
                        )
                    text += f" [{citations_dict[key]}]"
            formatted_text += text
    return formatted_text + "\n\n" + "\n".join(citations_list)
```